Finding sales prospects, filling in their contact details and placing them in an outreach sequence can all happen in a single Claude chat, drawing on 40+ data sources. The tool that offers this is the Unify plugin, whose page in the Claude marketplace sits at claude.com/marketplace/plugins/unify and closes its description with the words "Find, enrich, and sequence prospects in one chat."